**We scan Code Mode output with a `UserPromptSubmit` hook, though it sometimes blocks results we wanted. Will upgrading keep the scan working?**

No, so move the scan before you upgrade. On Claude Code v2.1.328 or later, `UserPromptSubmit` hooks don't receive the output of code from Code Mode, the experimental feature where Claude writes JavaScript that makes tool calls. That holds even for hooks an administrator sets in managed settings. Updating lets the blocked output through, but the hook also stops checking that output. Since you rely on the check, first move it to a `PostToolUse` hook, and then update Claude Code to v2.1.328 or later.